"Ship Your First Managed Agent" is a workshop in the `ship-your-first-managed-agent` directory of Anthropic's GitHub repository anthropics/cwc-workshops. It teaches Claude Managed Agents over four parts, and a coding agent writes all of the code. The learner's role is to paste one prompt per part and then talk to the agent that was built. The directory's AGENTS.md, titled "Notes for coding agents", holds the instructions that the coding agent follows, and it says to work one part at a time.